A hostname edit on the homepage of a live Sign in with Claude OAuth app (beta) restricts sign-in to test users until Anthropic approves it. The rule is broad: adding a hostname, removing it, and changing it all count, and so does a change limited to `www.` or another subdomain. Restoring the earlier hostname doesn't remove the restriction.